**Probing first and falling back in the MCP Inspector**

To have the MCP Inspector work out whether a server supports the 2026-07-28 revision of MCP, it can be told to try `server/discover` before anything else. If that attempt ends in any non-modern result, the Inspector proceeds with `initialize`, the handshake used for legacy servers from before the revision. This behavior is not the default, partly because the probe stalls when a legacy stdio server stays silent. It is enabled by setting the server's `protocolEra` to `auto`.